**Q: Aren't escalation efficiency and deflection rate the same number flipped around?**

They both involve human agents, but they measure different things for a Claude support chatbot.

Escalation efficiency is a task metric about judgment: does Claude recognize when a query needs a person and hand it over appropriately? You track correctly escalated conversations against those that should have been escalated but weren't, and aim for 95 percent or higher.

Deflection rate is a business impact metric: the percentage of inquiries the chatbot handles successfully with no human intervention. A typical goal is 70–80 percent, depending on how complex the inquiries are.